**Reusing an election key when an MCP App widget remounts**

A remounted MCP App widget on claude.ai on the web can have its server election key before the host delivers the `toolresult` event. That key ranks copies of the widget so that only the newest remains interactive. The widget persists the resolved key to `localStorage` and reads it back on the following mount; a key carried by `toolresult` then replaces the cached one for good. Correctness should not depend on this cache, which only serves as an optimization. The entry is stored under `hostContext.toolInfo.id`, a value that can survive a reload on the web.